Deletion by the developer is what ends the retention of a transcript in Claude Managed Agents; until then, the transcript stays stored. This persistence is part of the data handling terms for the beta memory stores feature, alongside its ineligibility for zero data retention (ZDR), which has an exception for self-hosted Managed Agents under Legacy ZDR. The resources that behave this way are Managed Agents sessions, which are stateful.